**Why a read-only memory file can differ on disk**

A file in a read-only memory store's directory can show modified content on your host while the store still holds the original. In Claude Managed Agents self-hosted sandboxes, a beta feature, `access: "read_only"` makes `write` and `edit` refuse changes, but other routes to the filesystem remain open locally. Those routes are `bash`, custom tools served from the sandbox, and MCP servers served from the sandbox. Whatever they change stays local and is never carried to the store.